One lawyer supporting $8 billion in revenue is the example Anthropic's case study gives of how thinly in-house legal staff can be stretched. In midsize and enterprise companies a single lawyer answers to dozens of internal stakeholders whose deadlines compete, while simple questions may still take hours to research and write up. That solo lawyer uses GC AI, the Claude-powered platform aimed at this ratio problem.